**Security owns our IAM policies, so leave those aside. What falls to me to arrange before Claude Platform on AWS accepts a first call?**

Four things remain once IAM permissions are someone else's job:

1. An active AWS account with a subscription to Claude Platform on AWS.
2. The AWS CLI, installed and configured.
3. Outbound web identity federation enabled on that AWS account. This is a one-time step, and the capability is off by default.
4. Your workspace ID, which is listed under **Workspaces** in the Claude Console and on the AWS Console service page.

The IAM permissions are still required, so confirm with your security team that they are granted before you send the request.